**Must I go async to stream from Claude in Python?**

*An old forum comment convinced me streaming means rewriting my script around an event loop. It's a plain synchronous tool and I'd like to keep it that way.*

You can leave it synchronous. The Anthropic Python SDK allows both sync and async streams of Messages API responses, so pick whichever style your program already uses. A synchronous script can open `client.messages.stream(...)` in an ordinary `with` block on an `anthropic.Anthropic()` client. The Python SDK offers multiple ways of streaming, and so does the Anthropic TypeScript SDK. If you later work in PHP, the Anthropic PHP SDK provides streaming through `createStream()`. Each SDK's own documentation has the details of its streaming options.